Amara, deputy general counsel at an insurer, dislikes reports that list findings and then simply stop. When her team's analysis of a new AI rule finishes, she wants to see her possible moves laid out so she can choose one.

The reg-gap-analysis skill in Anthropic's claude-for-legal repository tells Claude to close with a next-steps decision tree, following the `## Outputs` section of CLAUDE.md, the plugin's configuration file. Five default branches exist: draft the X, escalate, get more facts, watch and wait, and something else. The skill calls them "a starting point, not a lock-in," and Claude is to customize the options to what the analysis just produced.

The choice stays with Amara. In the skill's words, "The tree is the output; the lawyer picks."